Common ownership earns no exemption when code in a Claude Managed Agents (beta) cloud sandbox with `limited` networking calls the Claude API. A company may own both the organization running the session and the one that issued the key, and the key is still treated as an outsider's. Trust is what changes this: access tokens and API keys from a trusted organization are not treated that way, unless the call triggers a Claude Code routine. The Claude API restrictions name the outsider category "another organization".